The unified HIPAA configuration, an organization setting on Claude Enterprise plans, turns off the **Allow network egress** toggle when it is applied, unless an Owner accepted the toggle's terms. This includes a move from the earlier HIPAA configuration for Claude Code (local mode) and Cowork (local mode). Applying it can turn off other settings as well. If Cowork tasks need hosts beyond `anthropic.com`, `claude.com` and a monitoring collector, an Owner must turn the toggle on in **Organization settings > Capabilities**.